An advertising agency charges each client for the slogans that its internal tool generates with Claude. One client disputes an invoice, and the developer finds that the billing code adds up every output token count it sees while a reply streams.

That addition is the bug. Near the end of a Claude Messages API stream, one or more `message_delta` events report top-level changes to the final `Message` object, such as the stop reason:

```sse
event: message_delta
data: {"type": "message_delta", "delta": {"stop_reason": "end_turn", "stop_sequence":null}, "usage": {"output_tokens": 15}}
```

The token counts in this event's `usage` field are cumulative. Each one is a running total and not an increment, so summing across events counts the same tokens more than once. The billing code should overwrite its stored figure at each `message_delta` and keep the last one. It can record `stop_reason`, here `end_turn`, from the same event.